A security architect at an insurer keeps the server inventory in one tool, user accounts in another, and threat reports in a third. Deciding what to fix first means stitching them together by hand.

Accenture's Cyber.AI is built around joining such information. Anthropic's May 21, 2026 article on its cybersecurity partners describes it as an agentic platform that connects assets, identities, threats, and controls into a single operational model. Claude Opus reasons across that model, and the platform runs detection, prioritization, and remediation as a continuous loop.

Anthropic listed Cyber.AI among the offerings that close the gap between finding a vulnerability and fixing it, a gap where it said much exposure lives because triage, prioritization, patch testing, and cross-team handoffs all take time.